**Q: After we put a `managed-mcp.json` on our runner hosts, the claude.ai connectors vanished from self-hosted sessions. Coincidence?**

No, it's the expected behavior. Claude Code loads servers from the enterprise-scope managed MCP file at these paths:

- Linux: `/etc/claude-code/managed-mcp.json`
- macOS: `/Library/Application Support/ClaudeCode/managed-mcp.json`

While that file exists on a self-hosted runner host, Claude Code skips the MCP servers that Anthropic's control plane delivers, claude.ai connectors included, apart from a few exceptions. A warning on the session child's stderr lists what was skipped. The runner records that stderr at the `debug` log level, so look there. Before Claude Code v2.1.229, such sessions exited at startup with an error. Self-hosted environments are in public beta on Team and Enterprise plans.